Over IPv4 and IPv6 alike, inbound traffic to the proxy machine is blocked unless it fits one of three paths. Runners' networks, or a TLS terminator in front, may connect on the port you set (8443 in the examples). The network you connect from may use SSH when the machine is a VM. Monitoring, probes, and load balancer health checks may optionally use the health listener on port 8081. The first path is the listener of the self-hosted Agent Proxy, a public beta feature of Claude Code.